**Picking a microphone and muting yourself in the Zoom Video SDK for Linux**

Choosing audio devices in the Zoom Video SDK for Linux starts with `getMicList()` and `getSpeakerList()`, followed by `selectMic(deviceID)` or `selectSpeaker(deviceID)`. Muting oneself is `muteAudio(true)`, reversed by `unmuteAudio()`, while `startAudio()` and `stopAudio()` start and stop one's audio. All of these affect the local user's own audio, and the Zoom plugin's video-sdk skill documents them on `IZoomVideoSDKAudioHelper`.

```cpp
IVideoSDKVector<IZoomVideoSDKMicDevice*>* mics = audio->getMicList();
IVideoSDKVector<IZoomVideoSDKSpeakerDevice*>* speakers = audio->getSpeakerList();
audio->selectMic(deviceID);
audio->selectSpeaker(deviceID);
```